**Q: @Claude profile network rules: what do they control, and what do they match on?**

They control outbound network access, and they are matched on host, path, and port. In an @Claude identity profile, which is a named, reusable bundle of policy, the network rules are ordered allow/deny entries. Each entry either allows or denies the outbound traffic that it matches.

The position of an entry in the list matters, because the first matching rule wins for each request. The `config-guide` skill of the `claude-tag-troubleshoot` plugin, in the GitHub repository anthropics/claude-tag-plugins, describes these rules.